**The `behavior` field in a TypeScript `canUseTool` result**

`behavior` is the field in which a `canUseTool` approval callback in the TypeScript Claude Agent SDK states its decision. Returning `behavior: "allow"` with `updatedInput` makes the tool execute with the original or a modified input. Returning `behavior: "deny"` with a `message` means the tool doesn't execute, and Claude sees that message.

```typescript
// Allow
return { behavior: "allow", updatedInput: input };

// Deny
return { behavior: "deny", message: "User denied this action" };
```